The `first-run` skill, a guide for new users of the computer-use-best-practices demo in Anthropic's claude-quickstarts repository, has Claude confirm that a virtual environment is active and that dependencies are installed. It does so with this import test:

```bash
python -c "import computer_use, playwright; print('ok')"
```

If the import fails, the skill tells Claude to point the user to the Installation section of the demo's `README.md` and stop there.